Rust developers targeting Claude in Microsoft Foundry enable a feature flag on the main Anthropic crate, whereas languages such as TypeScript and C# install a dedicated Foundry package. The setup also adds `tokio` by running `cargo add tokio --features macros,rt-multi-thread`. The command that installs the SDK with the flag is `cargo add anthropic --features foundry`, so the feature to remember is `foundry` on the `anthropic` crate.